**`id` validation for Claude Tag channels and workspaces**

An `id` sent to the Claude Tag API can fail in two distinct ways. If it isn't a valid identifier of its kind, the response is `400`. If it is a valid Slack channel or workspace `id` (the API issues these with the prefixes `slch_` and `slws_`) but names none of the organization's channels or workspaces, the response is `404`. The API is a beta that only Claude Enterprise organizations can use.